The prior-auth-review-skill, Anthropic's skill for payer review of prior authorization requests in the anthropics/healthcare repository, sets a data quality threshold for clinical data extraction. If extraction confidence is below 60%, Claude is instructed to warn the user, showing the confidence score and the low-confidence areas. It must also offer three options: continue, request additional documentation or abort.